Three requirements sit on the whiteboard of a team building a film-archive catalog. They want to reuse long production notes across many questions, measure request size ahead of time, and process a backlog in bulk. Every summary must also point to the passage behind it, and the team fears having to choose.

On Claude Platform, the citations feature returns the exact passages supporting each claim, and it works together with prompt caching, token counting and batch processing. Those three features match the three requirements. For caching, `cache_control` goes on the top-level document content block; the citation blocks in responses cannot be cached directly. One combination is ruled out. Citations cannot be used with structured outputs, and a request that enables citations while including `output_config.format` gets a 400 error.